A doctoral student is polishing her conference talk the night before. Some slide titles are wordy and need rewriting; others read fine but look inconsistent. She wants to know whether the presentation plugin she added to Claude has something for both jobs.

Her plugin, Zoho Show from the Claude marketplace, lists two slide text tools:

```
createSdkPresentationSlideTextEdit
createSdkPresentationSlideTextStyle
```

One is named for editing text and the other for styling it, which matches her two kinds of fix. Text inside table cells has its own named tools in the plugin, `createSdkPresentationSlideTableEditcelltext` and `createSdkPresentationSlideTableSetcelltext`. The Zoho Show listing says the plugin can refine individual slides, so she can describe her changes in the chat.